Claude Opus 5.6 and Claude Sonnet 5.6 lack three features on Claude Platform. Neither has fast mode, unless Anthropic's documentation lists it for the model. Neither offers 300K batch output. Neither supports `computer_20251124`, the earlier computer use tool, and that absence covers Amazon Bedrock too. Code that depends on any of the three needs changes before it targets these models.